The Meeting SDK React Native 5-Minute Preflight Runbook is a file named `RUNBOOK.md` in the Zoom plugin, a partner-built Claude plugin for planning, building and debugging Zoom integrations. It is kept in the GitHub repository anthropics/knowledge-work-plugins, in the directory `partner-built/zoom-plugin/skills/meeting-sdk/react-native/`. Its opening instruction is "Use this before deep debugging": a developer works through it first when a Zoom Meeting SDK integration in React Native needs attention.